**The `topContacts` property in Common Room**

`topContacts` is an Organization property that, according to the Common Room plugin's `account-research` skill, returns up to 5 names and titles. It includes no scores, and it can still list people who have left the company. The skill therefore gives it two uses: a quick "who's there" answer, and a check for departures. Claude is told not to treat it as the ranked contact list for the account.